Every month Ingrid, a freelance translator, writes nearly the same overdue-invoice note to one company, changing only the number, the amount and how late it is. She is testing Anthropic's email-agent demo from the claude-agent-sdk-demos repository and wants that note behind a single chat button.

The demo's action-creator skill shows a pattern for this: sending an email to a specific recipient. The handler, the function that runs on a click, builds the body from a template string filled with the action's parameters, sends it with `context.sendEmail({ to, subject, body })`, and returns the result. In the skill's example the recipient address is fixed in the code while the invoice details vary:

```typescript
const body = `Hi ${recipientName},
Your invoice ${invoiceNumber} for ${amount} is ${daysPastDue} days past due...`;

await context.sendEmail({
  to: "accounts.payable@acmecorp.com",
  subject: `Payment Reminder: Invoice ${invoiceNumber}`,
  body
});
```

Ingrid's version would carry her client's address in `to`.